**Which role does a tool's output go under?**

*I ran the tool Claude asked for and I'm about to send the output to the Claude Messages API. I expected a dedicated role for tools. What should the message look like?*

The output goes in a `user` message, wrapped in a content block of type `tool_result`:

```json
{
  "role": "user",
  "content": [
    {
      "type": "tool_result",
      "tool_use_id": "toolu_01T1x1fJ34qAmk2tNTrN7Up6",
      "content": "Morning fog, then sun. High of 64°F, wind 15 mph."
    }
  ]
}
```

The block's own `content` holds what the tool returned, a weather forecast string in this example. `tool_use_id` repeats the `id` of Claude's `tool_use` block, the block in which it made the call. Place this message after the `assistant` message that contains that call.